**What does a Claude Code self-hosted runner return from its health check? I want to parse it.**

In a Claude Code self-hosted environment (public beta on Team and Enterprise plans), the runner's `GET /healthz` response has a JSON body that describes its current state:

```json
{
  "status": "ok",
  "runner_id": "ccrunner_...",
  "active_sessions": 2,
  "connected": true,
  "last_error": null,
  "last_poll_at": "2026-03-31T18:04:11.220Z",
  "last_poll_age_ms": 842
}
```

The seven fields are `status`, `runner_id`, `active_sessions`, `connected`, `last_error`, `last_poll_at`, and `last_poll_age_ms`. When you write the parser, allow for `last_poll_at` and `last_poll_age_ms` being `null` until the first poll succeeds, and note that `connected` and `last_error` need Claude Code v2.1.347 or later.